**How do I submit a whole pile of Claude message requests at once instead of one by one?**

Use the Create a Message Batch endpoint in the Claude API. A Message Batch is a group of Message creation requests handed over together, and this endpoint is the one that accepts such a group. The method is POST and the path is:

```
POST /v1/messages/batches
```

Pay attention to the method, because the same path answers a different purpose under GET. A `GET` to `/v1/messages/batches` lists the Message Batches in a Workspace, while a `POST` to that path sends a new batch of Message creation requests.